**Authenticating, previewing and confirming when provisioning the Linear agent**

An API key placed only in `.env` will not authenticate provisioning in the Linear × Claude Managed Agents quickstart, because the provisioning command ignores that file. Either run `ant auth login` or export `ANTHROPIC_API_KEY`. To see the plan beforehand, use `--dry-run`. Where no terminal is available to answer the confirmation prompt, `--yes` skips it. The targets should be directory names like `agents` and `environments`, not `.`. All of these rules apply to `ant apply`.

```bash
ant apply --dry-run agents environments
```